Ingrid, a freelance developer on a Max plan, wired her issue tracker to start automated coding sessions, then searched her Claude Platform usage for the cost and found nothing. Her tracker calls Claude Code's experimental routine fire endpoint, `POST https://api.anthropic.com/v1/claude_code/routines/{routine_id}/fire`, which starts a run of a routine, a prompt with repositories and connectors saved in Claude Code on the web.

She was looking in the wrong place. The address is on api.anthropic.com, but the endpoint belongs to the Claude Code product and is billed as Claude Code subscription usage on claude.ai, not as Claude Platform usage. Sessions started this way draw down the same subscription usage as her interactive sessions, so a chatty tracker uses up what she has for hands-on work. The endpoint requires a claude.ai account on a Pro, Max, Ultra, Team or Enterprise plan with Claude Code on the web enabled.